Paste an essay into a conversation and ask Claude Opus 5.6 to critique it, and the model works from the text it already has. The same direct handling applies to a request for a short poem, an explanation of recursion, a basic physics question or a simple hello. All of these rest on stable knowledge or on material already supplied, so the model replies without searching, even when the Claude API request includes the web search tool.